# Worked example: the Trail Tee family in commerce-agents

Anthropic's commerce-agents repository models a product with options as a *family*, and each purchasable combination as a *variant* with its own id, price and stock. Its backends guide uses this product:

```text
product  P-88  "Trail Tee"
  option  size: S M L
  variant V-1  S  24.00  12 in stock
  variant V-2  M  24.00   0 in stock
  variant V-3  L  26.00   4 in stock
```

**Content.** The title "Trail Tee", the description and the image belong to family P-88. A variant may override any inherited field, as a color with its own image would. In the family's details, V-1, V-2 and V-3 each appear as a compact row holding the id, option values, price, stock and only those fields that differ.

**Figures.** The storefront shows a "from" price taken from the cheapest in-stock variant, here V-1 at 24.00. The merchant portal takes the cheapest variant regardless of stock, also 24.00, and sums stock to 16. Suppose V-1 sells out. The storefront price becomes 26.00, and the family stays in stock because V-3 is. The portal price remains 24.00, so the catalog shows no move, and portal stock falls to 4. For the per-variant range, the portal reads the pricing context.

**A request for size M.** V-2 exists but cannot be bought. When `add_to_cart` names it, the backend raises `Unavailable` with a message made only of ids: V-2 is out, and siblings V-1 and V-3 are in stock. The executor relays that message and writes nothing. `NotOffered` and the `enable_*` switches serve a different case, things the store does not sell at all.

**A request for size XL.** No XL row is listed, so the tee is not sold in XL. The agent says so and offers the nearest listed variant.